**When the Java SDK for Claude first appeared**

December 9, 2024 is the starting date of Anthropic's Java client library: the initial commit shipped that day as 0.1.0-alpha.1 of anthropic-sdk-java. The first version number without an alpha suffix came on January 31, 2025. That release gave Java developers helpers for variants of a discriminated union (a type that holds one of several tagged alternatives) when the variant has a single required property, and it was numbered 0.1.0.